**Decision guide: which road does a Jamf AI use case take?**

Jamf governs employee AI use with a model called "One Framework, Three Roads." Nick Benyo, Principal Solutions Architect on Jamf's Enterprise AI and Automation team, developed it. One consistent set of principles on data security, acceptable use and documentation applies to everything, while the path depends on how complex the use case is.

1. **Are you using an approved tool such as Claude Enterprise?** Take the Express lane. No special approval is required. An HR partner drafting job descriptions picks up the tool and goes.
2. **Are you configuring something, such as a custom Skill or an MCP connector?** Take the Toll Road. The use case needs documentation and department-level review.
3. **Is it a fully custom API implementation?** Take the Off-Road path, which requires architecture and security sign-off. A software engineer embedding Claude into a workflow knows that architecture sign-off is needed.

The model is meant to be self-sorting, so that nobody has to ask which process applies and governance does not become a gate that slows adoption to a crawl.

These paths sit beside a split in Jamf's technical design. Claude Enterprise handles broad knowledge work through a governed interface, and Claude on Amazon Bedrock gives developers controlled API access for embedded workflows that don't need a human at every step. Bedrock's usage-based pricing suits engineering-driven workloads where per-seat licenses don't make economic sense.

Anthropic's case study reports the result as 285 documented use cases across all 16 departments, 98 fully implemented, without compliance exposure or ungoverned sprawl.